Both starting an agent session and continuing one stop being possible in a Claude Platform workspace after a particular setting is enabled. A session that was open beforehand rejects further messages, and the workspace won't create a fresh Claude Managed Agents session either. The setting responsible is Enterprise Frontier Safeguards (EFS), which makes a workspace refuse some features whether that workspace is new or already in use.